**Same editor tool across models and providers**

*We're deciding between a few hosting options and may mix Haiku, Sonnet and Opus models. Would any choice cost us Claude's text editor tool?*

None of the supported platforms or models would. The text editor tool is available on every model, from Claude Haiku 4.5 to Claude Sonnet 5.6 and Claude Opus 5.6, through the Messages API. It has stable status on all seven platforms:

- Claude API
- Amazon Bedrock
- Amazon Bedrock (bedrock-runtime)
- Claude Platform on AWS
- Claude Models on Google Cloud (Anthropic managed)
- Claude Models on Google Cloud (Google managed)
- Microsoft Foundry

When mixing models, note that `text_editor_20250728` adds 974 input tokens on Claude 4.7 and later models and Claude Mythos Preview, and 745 on Claude 4.6 and earlier.